**Permanent steps and temporary holds when linking a staff organization for EFS**

Enterprise Frontier Safeguards (EFS) is a beta offering for Claude. A company that offers EFS to its customers can also get it for its internal organization, the separate organization for its staff's use of Claude. Some of the rules for doing so concern steps that can never be reversed, and others apply only until a certain event.

Two steps are permanent. The first is the link between the internal organization and the organization that carries customers' traffic. It can't be undone, whether the internal organization was newly created or already existed, and afterward only someone who is an admin of all the linked organizations can make changes in the Verification Portal. The second is HIPAA readiness. It can't be switched off once it is on, and an organization that has it on can't get EFS, so leave it off for the internal organization.

The first temporary hold lasts until the link exists. During that time, don't open the Verification Portal (https://portal.anthropic.com) with the internal organization, don't accept terms with it, and don't request zero data retention (ZDR) for it. Each of these actions can block the link.

A second hold applies when the portal says that it copies ZDR to the organization you create, and it lasts until Legacy ZDR is on there. Requests sent from the new organization before that point are retained, although your other organizations aren't affected. Three actions in the new organization stop the copy during this period: setting up EFS, setting up a customer-managed key, and turning off Anthropic Human Review.